Claude for Financial Services is one of Anthropic's industry solutions, which are specialized resources and connectors for regulated and vertical industries. It offers getting-started material, workflows, prompting strategies, skills and market data connectors. Skills are reusable instruction sets that teach Claude specialized workflows and domain expertise. The market data connectors cover FactSet, S&P Global, Moody's, Morningstar, PitchBook, LSEG, Aiera and Daloopa.